**Helping an AI assistant see what went wrong in production**

Priya is a backend developer at a small logistics company. When her app breaks, she copies error messages out of her monitoring tool and pastes them into a chat with Claude. She wonders whether Claude could reach that error information itself.

The Claude marketplace on claude.com lists a Sentry connector for this purpose. The listing describes it as a way to "search, query, and debug errors intelligently." Its stated aim is to give Claude access to Sentry context so that applications can be debugged faster.

To set it up, Priya opens the Sentry listing at claude.com/marketplace/plugins/sentry-connector and chooses the "Add to Claude" option, which opens in a new tab. According to the listing, the connector then provides access to Sentry Issue and Error details.